**Applying console settings while keeping API keys and tokens usable**

An administrator may want Claude Code to apply an Enterprise Admin Console organization's settings once a user signs in, while API keys and tokens remain allowed. `forceLoginOrgUUID` does not fit that need, because it does not leave API keys and tokens allowed. Claude Code 2.1.336, released December 3, 2026, introduced a managed setting that does both things, named `allowedAdminConsoleOrgUUIDs`.